The collector at a grocery wholesaler already pulls audit events without trouble. Its developer now wants the same job to fetch today's security results for comparison, and needs to know whether the existing credential is enough.

On Claude Platform, comparing stored Security posture events with current results uses two parts of the Compliance API, and each has its own scope. The job needs a Compliance Access Key that covers the organization being checked, with:

- `read:compliance_org_data` for the Security posture endpoint, which returns current results;
- `read:compliance_activities` for the Activity Feed, which delivers the attestation activities.

A key with `read:org_audit` serves for both. If the wholesaler's key carries only `read:compliance_activities`, it covers the feed half alone, so the job also needs `read:compliance_org_data`, or else `read:org_audit`. The Compliance API must be enabled first.